**An hour that restarts with each answer**

After a create request for a Claude API message thread (beta), or a request without `thread`, is answered by a fallback model, a window of about an hour opens. Within it, create requests for the same conversation that carry `fallbacks` might reach the fallback model with no attempt on the model you asked for. Each answered request restarts the window, and the API stores no such turn. Continue requests never open or use the window, and it doesn't exist under zero data retention or customer-managed encryption keys. This behavior is called sticky routing.